# Design note: where to define an approving hook for Claude Code auto mode

**Context.** Auto mode is the Claude Code permission mode in which a classifier reviews actions instead of the user. Our deployment skill defines a `PreToolUse` hook that returns `"allow"` for its release commands, and in auto mode that approval has no effect.

**Cause.** From Claude Code v2.1.345, auto mode ignores an `"allow"` from a `PreToolUse` or `PermissionRequest` hook that lives in a skill, command, or subagent. Such a hook can still deny a call. An `"allow"` with `updatedInput` also keeps working for two tools, `AskUserQuestion` and `ExitPlanMode`.

**Option A: leave the hook in the skill.** Its denials continue to work, and its approvals of release commands stay ignored in auto mode.

**Option B: move the hook to a settings file.** This lifts the limit and is meant for a hook you trust. Where an organization blocks users' own hooks, an administrator has to add it to managed settings instead. Two consequences follow. The hook runs on matching calls whether or not the skill is active, and a call it allows can skip the classifier.

**Reach of option B through `/cd`.** A hook placed in project settings also reaches sessions that move into the project. As soon as `/cd` moves a session, Claude Code applies the destination's project settings with their permission rules and hooks, plus its skills, subagents, enabled plugins (apart from ones needing an install), local-scope MCP servers, and `.mcp.json` servers under the usual startup approval. Its `env` values are layered over the previous directory's, which stay in effect.

**Decision.** We keep option A, because the approval should not apply outside the skill.